The Java accessor `client.files()` reaches the Claude Files API, the part of Claude Platform that stores uploaded files so that messages can reference them by ID. The Files API has left beta, so calls through this accessor carry no beta header. That form of access depends on the SDK release: the Anthropic Java SDK must be version 2.56.0 or later. Code written earlier against the `files-api-2025-04-14` beta header can be moved off it and onto `client.files()`.

```java
FileMetadata meta = client.files().upload(
    FileUploadParams.builder()
        .file(Paths.get("/path/to/doc.pdf"))
        .build());
```